Profiles in the `ant` CLI for the Claude API remember the OAuth scope set chosen at `ant auth login`, and every token a profile mints carries that set. This is the reason for splitting work: privileged tasks go on a dedicated profile such as `admin`, while day-to-day inference stays on an unprivileged one such as `default`. Either `--profile` or `ANTHROPIC_PROFILE` selects the profile:

```sh
ant --profile default models list
ANTHROPIC_PROFILE=default ant models list
```